**The `"fresh"` worktree base together with the sandbox**

The `"fresh"` value of `worktree.baseRef` is the Claude Code default, and it branches a new git worktree (a separate working directory) from the repository's default branch on the remote. If you also use the Claude Code sandbox and want to begin from the latest default branch, take two steps: fetch from `origin` yourself, then give `--worktree` a name that isn't in use yet.

```bash
git fetch origin
claude --worktree feature-auth-2
```

Reusing an old name won't do it, because Claude Code doesn't reset an existing worktree while the sandbox restricts file writes in the session.